Claude Haiku 5.5 is the sole Haiku entry for keep-tail compaction, the Messages API beta (`compact-2026-09-04`) that summarizes older turns while the application resends the latest ones word for word. Every platform offering the feature lists it: the Claude API, Amazon Bedrock, Amazon Bedrock (bedrock-runtime) through InvokeModel, Claude Platform on AWS, Claude Models on Google Cloud (Google managed), Microsoft Foundry (hosted on Anthropic) and Microsoft Foundry (hosted on Azure).